**Q: How does the On-Call Kit catch incidents that everyone forgot to close?**

It uses what the ONCALL.md policy template calls a "zombie sweep", which runs through two recurring reports. The morning sitrep (situation report) lists every open incident with no update for a team-set period, shown in the template as the placeholder `{{24h}}`. The weekly handoff lists those quiet for a longer period, with the placeholder `{{72h}}`. Both values are set by a human on your team during setup of Anthropic's kit.

The sweep prompts people to act. The template's sample wording is "record still says active, thread silent since yesterday: close it or update it." Closing stays with humans, because the policy says Claude never changes an incident's state.